Finding out which Claude Code sessions produced a pull request is a matter of scanning, according to Anthropic: each row has status indicators, and peeking at a session shows a title. Anthropic listed this "See what shipped" pattern among those it observed from early users of agent view, the session manager it released in May 2026.